**Hedged request: how it runs and when it is allowed**

A hedged request is a technique for bounding the slowest Claude API tasks. The application launches an attempt and waits until a deadline it has chosen. If the deadline arrives first, it starts a second attempt, and the result it keeps is from whichever attempt finishes sooner. Since the operation may be carried out by both attempts, hedging is restricted to operations that are safe to run twice.